The Safety data bucket and the Case bucket are two roles in Enterprise Frontier Safeguards (EFS, in beta). The first holds Sealed Safety Data, encrypted in Anthropic's format, and the second receives readable Transcripts and Safety Cases. One bucket can fill both roles, and you should plan on that. A workspace that selects a different bucket for cases might not receive Transcripts and Safety Cases in it, even if the save succeeds.